**Checking before I install: the Computer Toolset Quickstart needs `anthropic` 2.0 or newer on the Python side, correct?**

Correct. The Computer Toolset Quickstart in anthropics/claude-quickstarts needs an Anthropic SDK that includes the computer toolset helpers. In Python that is `anthropic` 2.0 or later, where the helpers are in `anthropic.tools.computer`. In TypeScript it is `@anthropic-ai/sdk` 1.0 or later, with the helpers at `@anthropic-ai/sdk/helpers/beta/toolsets`. The `requirements.txt` and `package.json` files pin these versions. You also need Python 3.10+ or Node.js 20+, and an Anthropic API key set in the `ANTHROPIC_API_KEY` environment variable. For Python, the install looks like this:

```bash
cd computer-toolset/python
python -m venv .venv && source .venv/bin/activate
pip install -r requirements.txt
```